**Q: New to the observability side here. How do I get real plugin names into the Claude Code events we export, and not only the names of the official ones?**

Set this environment variable for Claude Code:

```bash
OTEL_LOG_TOOL_DETAILS=1
```

With it, the OpenTelemetry plugin loaded and plugin installed events include the names of plugins from the community and third-party marketplace tiers. A tier is the category of the marketplace, or catalog, that a plugin came from.

Without the variable, the two events behave differently. The loaded event sets `plugin.name` and `marketplace.name` to the literal string `third-party`, while the installed event leaves the name fields out. Official-tier names appear in the loaded event as they are, with or without the variable.